A platform administrator notices that the company's gateway strips parts of response headers, and she wonders how AI applications will still learn where to sign in for the server at `https://your-server.com/mcp`.

Model Context Protocol (MCP) authorization over HTTP offers two ways to publish the Protected Resource Metadata (PRM) document, which names the authorization servers an MCP server trusts. The server must either include the `resource_metadata` pointer in the `WWW-Authenticate` header of its 401 response or serve the document at a well-known URI. It can do both.

When the pointer is missing, the MCP client first tries `/.well-known/oauth-protected-resource` followed by the path of the MCP endpoint, then the same URL without the path:

```text
https://your-server.com/.well-known/oauth-protected-resource/mcp
https://your-server.com/.well-known/oauth-protected-resource
```

Serving the document at one of these locations keeps discovery working without the pointer.